**Q: We already collect OpenTelemetry data from Claude Code. For debugging I need to see exactly what goes to the API and what comes back. Is there a switch?**

There is an environment variable for it: `OTEL_LOG_RAW_API_BODIES`. Claude Code 2.1.111, released April 16, 2026, added it as a debugging aid. It makes Claude Code emit the full API request bodies and the full API response bodies, and it sends them as OpenTelemetry log events. Look for the payloads among your log events, and confirm with `claude --version` that the machines you are debugging run 2.1.111 or later.